**Choosing where to call Claude: a decision guide**

Claude can be reached in two ways: through the first-party Claude API, which Anthropic serves at `https://api.anthropic.com`, or through a cloud platform on AWS, Google Cloud, or Microsoft Azure. Three questions settle most cases.

*Is this a new integration with no tie to a cloud vendor?* Pick the first-party Claude API. It offers direct access to the newest models and features, and Anthropic handles billing and support. It also suits teams that want the full feature set or a direct relationship with Anthropic.

*Do you already have cloud commitments, specific compliance requirements, or a need for one consolidated cloud bill?* A cloud platform fits better, because it plugs into the provider's billing and its identity and access management (IAM). The trade-off is that which features a platform has, and when it gets them, differs from one platform to the next.

*If cloud, which platform?* The choices fall into two groups by who operates them:

| Operator | Platform | Cloud |
| --- | --- | --- |
| Anthropic | Claude Platform on AWS | AWS |
| Anthropic | Claude Models on Google Cloud (Anthropic managed) | Google Cloud |
| Anthropic | Microsoft Foundry | Microsoft Azure |
| Partner | Amazon Bedrock | AWS |
| Partner | Claude Models on Google Cloud (Google managed) | Google Cloud |

One feature shows how availability can narrow the list. Claude Managed Agents, which runs agent sessions in managed cloud sandboxes, is offered through the first-party Claude API, Amazon Bedrock, Claude Platform on AWS, and Claude Models on Google Cloud (Anthropic managed). A team that needs Managed Agents on Google Cloud should therefore look at the Anthropic managed variant.